**Migration plan: consolidating repository tools and moving them to a self-hosted sandbox**

*Starting point.* A code-review agent in Claude Managed Agents (beta) has three older custom tools, `ant__create_pr`, `ant__review_pr` and `ant__merge_pr`. Custom tools are operations run outside Claude, which only issues the request. The Git host they call has an MCP server inside the company network.

**Step 1. Map where the agent is used.** A new session is refused with a 400 error when an `ant__` custom tool is on the session's agent after overrides, on an agent in `predefined_agents` of `subagents`, or on an agent in `predefined_agents` of `workflows`. The review agent is referenced from one list of each kind, so those sessions are blocked too. Java and PHP code shows the list as `predefinedAgents`; C# and Go code shows `PredefinedAgents`.

**Step 2. Leave running work alone.** Existing sessions are unaffected by the names.

**Step 3. Replace all three names in one update.** The agent accepts an update only if it sends `tools` (`Tools` in C# and Go) without such a name. Since the tools must be renamed or removed anyway, fold them into one:

```json
{
  "type": "custom",
  "name": "repo_pr",
  "description": "Creates, reviews or merges a pull request. Use it for pull request work only, not for editing files. The action parameter selects the operation. A merge cannot be undone with this tool.",
  "input_schema": {
    "type": "object",
    "properties": {
      "action": {"type": "string", "description": "create, review or merge"}
    },
    "required": ["action"]
  }
}
```

One capable tool with an `action` parameter leaves less doubt over selection than three narrow ones.

**Step 4. Serve it from the sandbox.** In sessions that run in a self-hosted sandbox, the environment worker can serve custom tools, including one that wraps the internal MCP server.